**Unavailable role data versus an empty role list**

When role data for an RBAC (role-based access control) Group is temporarily unavailable, Anthropic's public beta Terraform provider signals it with `null` in place of the list of attached RBAC Role IDs. Such a result should not be taken for an empty list, and retrying is the way to distinguish one from the other. The attribute that behaves this way is `role_ids`, found in the `anthropic_rbac_group` data source.